**Questions about watching cluster jobs in Binder Gauntlet**

Binder Gauntlet is a plugin in Anthropic's anthropics/life-sciences repository for designing and checking de novo miniprotein binders. In its Route B, a Claude Code session runs the GPU steps as batch jobs on Kubernetes or Slurm.

*Is there a helper script that submits and monitors the jobs?*
There is none, by design. The session calls `kubectl` and `sbatch` itself, following the rules given in the plugin's cluster README. The authors reason that platform teams already have conventions for GPU jobs, and that direct calls adapt to those conventions faster than a tool of their own would.

*Why might a Kubernetes Job sit in `Pending`?*
One cause that the README names is the GPU quota: Jobs beyond it stay `Pending`. This matters because a Job's deadline counts the time spent waiting, which is why the README lists a known GPU quota among the things the cluster side needs.

*How is a Slurm job checked?*
These two commands give the status and the reason for a failure, the second taking the job's id:

```bash
squeue -u $USER
sacct -j <id> --format=State,Elapsed,MaxRSS
```

*Should the first cluster run be expected to work unchanged?*
The README does not promise that. It describes Route B as written down and not yet run on a customer's cluster, and it tells users to expect to adjust node selection, storage and the image for their site. The design loop has been run many times on single data-centre GPUs under Route A. Pushing each step through a cluster scheduler from a Claude Code session is what remains untested.